**My Claude Managed Agents sessions need pandas and Express. Does the agent have to install them itself at the start?**

It doesn't have to. A cloud environment in the Claude Managed Agents beta accepts a `packages` field in its `config`, and those packages go into the sandbox before the agent begins using it. In the Python SDK:

```python
environment = client.beta.environments.create(
    name="data-analysis",
    config={
        "type": "cloud",
        "packages": {
            "pip": ["pandas", "numpy", "scikit-learn"],
            "npm": ["express"],
        },
        "networking": {"type": "limited", "allow_package_managers": True},
    },
)
```

Execution order is alphabetical by package manager: apt, then cargo, gem, go, npm and finally pip. In this example npm therefore runs ahead of pip, even though `pip` is written first.